I've built financial models in Excel for fifteen years. Before I move anything over, can Claude Sheets do everything that Excel does, and what are my options if it can't?

It could not at launch. When Claude Sheets, Claude's prompt-built spreadsheet feature, entered beta on November 10, 2026, Anthropic wrote that "The spreadsheet functions are simple for now." For people who need all of Excel, Anthropic named two routes. One is to export the sheet, either as an .xlsx file or as CSV. The other is to use Claude for Excel. The words "for now" tie that limit to the state of the beta at its release.